When a task depends on information that an AI model never saw in training, such as a development after its knowledge cutoff (the date its knowledge was frozen), the model needs a way to reach that information from outside. Certain product features exist specifically to close this gap. The three identified in the Knowledge lesson of Claude Academy's AI Capabilities and Limitations course are web search, tool use, and retrieval, which includes RAG and MCPs.